**Q: Since archiving a workspace is under the beta API, I assumed the `anthropic-beta` header is mandatory. Is it?**

It is optional. The Archive Workspace endpoint in the Claude API's beta organization API (`POST /v1/organizations/workspaces/{workspace_id}/archive`) accepts two optional headers. One is `anthropic-version`, which takes a string. The other is `anthropic-beta`, which takes an array of `AnthropicBeta` values.

This request sets the version header, omits the beta header, and authenticates with a bearer token:

```bash
curl https://api.anthropic.com/v1/organizations/workspaces/$WORKSPACE_ID/archive \
    -X POST \
    -H 'Content-Length: 0' \
    -H 'anthropic-version: 2026-10-21' \
    -H "Authorization: Bearer $ANTHROPIC_API_KEY"
```